How many people at one company actually use an AI assistant each month? A chief information officer at a retailer asked her analyst for a real figure from a large employer, and she also wanted to know whether use stayed inside engineering.

The analyst pointed to the PayPal customer case study on claude.com, titled "Scaling AI for over 12K employees." According to that study, PayPal had more than 12,000 Claude Enterprise monthly active users. The count was of people active in a month, listed among the study's headline results as "12,000+". Use was also spread beyond a single department: the study said that PayPal employees used Claude across product, technology, and sales. The analyst reported the number as the case study's own claim about PayPal.